Every thirty seconds, a script written by Nadia, a site reliability engineer, sends an "are you alive?" message to her team's Model Context Protocol (MCP) servers. She is planning for the stateless protocol and wonders what the script should call.

SEP-2575, the Final MCP proposal created 2025-06-18, removes the `ping` method in both directions. Server-to-client ping goes because servers can no longer independently send requests. Client-to-server ping goes because any normal RPC call already proves that the server is live.

Connection-health checks move to transport-layer mechanisms: HTTP keep-alives, SSE (server-sent events) comments, and STDIO process status. Nadia treats a successful ordinary call as evidence of liveness, relies on keep-alives and SSE comments for HTTP servers, and watches the process for STDIO ones. SEP-2575 reflects the design at finalization, so the current MCP specification governs any later changes.